**Q: We ship once a quarter after a long planning and sign-off cycle. How different would that look if we modernized the way we work?**

Anthropic's Code Modernization Playbook calls this change development practice evolution. It says legacy waterfall methodologies must transform into continuous integration and continuous deployment (CI/CD) pipelines, with automated testing that catches issues before they reach production.

According to the playbook, deployment frequency rises from monthly or quarterly releases to multiple deployments per day, which lets organizations respond rapidly to market changes and customer feedback. The testing is also broad in scope: the playbook describes automated tests that validate performance, security and compliance requirements in addition to functionality, and it says quality improves as a result.